**Worked example: from ticket number to draft with `/kb-article`**

A support agent using the customer-support plugin from Anthropic's anthropics/knowledge-work-plugins repository wants to document a closed ticket. The plugin's `/kb-article` skill accepts a resolved issue, a ticket reference or a topic description, so the agent types:

```
/kb-article Ticket #4521 — customer couldn't export data over 10k rows
```

Because the input contains a ticket reference, the skill tells Claude to look up the full context in three places. The connected support platform supplies the ticket thread, the resolution and any internal notes. The knowledge base (KB) is checked for a similar article, which informs the choice between updating and creating new. The project tracker is checked for a related bug or feature request.

The draft is then presented in this frame:

```
## KB Article Draft

**Title:** [Article title]
**Type:** [How-to / Troubleshooting / FAQ / Known Issue / Reference]
**Category:** [Product area or topic]
**Tags:** [Searchable tags]
**Audience:** [All users / Admins / Developers / Specific plan]
```

Below those fields comes the full article, and after it a block titled Publishing Notes. The notes record where the article came from (a ticket number, customer conversation or internal discussion), existing articles to update if the content overlaps, the SME (subject-matter expert) or team whose review is needed if technical accuracy has to be verified, and a suggested review date.

Once the draft is on screen, Claude is instructed to offer follow-ups: checking the knowledge base for a similar article, adjusting technical depth for a different audience, drafting a companion article such as a how-to to go with a troubleshooting guide, or creating an internal-only version with additional technical detail.